A developer maintaining a real-estate listing generator changed his Claude call so that he could read response headers. The object he gets back is now the raw response, while the rest of his code was written to loop over the content blocks of a message. He wonders whether he has to decode the body himself.

In the Anthropic Python SDK, the result of `client.messages.with_raw_response.create(...)` has a `parse()` method. Calling it returns the `Message` object that `messages.create()` would have returned, so one request supplies both the headers and the message.

```python
import anthropic

client = anthropic.Anthropic()
raw = client.messages.with_raw_response.create(
    model="claude-opus-5-6",
    max_tokens=1024,
    messages=[{"role": "user", "content": "Describe a two-bedroom flat with a balcony."}],
)
print(raw.headers.get("request-id"))
message = raw.parse()
```

He passes `message` to the existing listing code, which needs no changes.